**Can I send straight from the Constant Contact app for Claude with no Constant Contact account?**

No, sending goes through an account. The app's listing in the Claude marketplace says that when you're ready to send, you connect or create a Constant Contact account to import your email and reach your audience. That gives two routes: someone who already has an account connects it, and someone who lacks one creates it. The listing places this step at the end of the workflow, after you have described the email, had the app generate the HTML, and refined the draft through chat feedback and live previews. With the account connected or created, you import the email into it.